**Async tools are ZDR eligible, so I assume that still holds if I move to message threads?**

That assumption breaks on a thread. Async tools on the Claude Messages API, where a `tool_result` with `status: "running"` keeps a slow call open, are eligible for zero data retention (ZDR), with restrictions that apply to Covered Models. Used without a message thread, they add no storage of their own. Message threads, however, aren't ZDR eligible. Once the conversation is on a thread, the thread's own retention applies to all of it, and that includes calls that are still running.